Plugin removal through the Claude Tag API (beta, Claude Enterprise only) can be hard to reverse. After a plugin leaves a Claude Tag Bundle, which gives Claude tools in Slack, the API can't add it back in some cases, such as when the plugin is limited to a group of members. Organizations with restricted changes face a broader limit and might be unable to add back any plugin at all.